A developer's travel-planning agent already drops old search results as conversations grow. Now he wants it to drop old reasoning too, and he is about to add the new rule at the bottom of his existing list.

That order is wrong. Context editing in the Claude API takes its strategies from the `edits` list of `context_management`. When `clear_thinking_20251015` (which clears old thinking blocks) is combined with `clear_tool_uses_20250919` (which clears old tool results), the `clear_thinking_20251015` entry must come first:

```python
context_management={
    "edits": [
        {"type": "clear_thinking_20251015",
         "keep": {"type": "thinking_turns", "value": 1}},
        {"type": "clear_tool_uses_20250919",
         "trigger": {"type": "input_tokens", "value": 35000},
         "keep": {"type": "tool_uses", "value": 5}},
    ]
}
```

He passes this to `client.beta.messages.create` in the Python SDK. The Claude Cookbook tutorial for Claude Sonnet 4.6 (May 22, 2025) described the feature as beta, requiring `betas=["context-management-2025-06-27"]` and, for the thinking strategy, thinking enabled in the call.